A developer at a garden-supply shop asks her document search for three passages about pruning and gets only one back. She suspects a bug, since her code indexes into the third result.

She is using `SummaryIndexedVectorDB` from the Claude Cookbook RAG (retrieval augmented generation) guide, published July 2, 2024, and the behavior is by design. The Python method `search(query, k=3, similarity_threshold=0.75)` scores every chunk by dot product with the query embedding and ranks from highest to lowest:

```python
similarities = np.dot(self.embeddings, query_embedding)
top_indices = np.argsort(similarities)[::-1]
```

It keeps a chunk only when `similarities[idx] >= similarity_threshold` and stops after `k` matches. Each result is a dict with `metadata` (the chunk) and `similarity` (the score). So `k` is a maximum, and fewer results come back when few chunks reach 0.75. She can loop over whatever is returned or pass a lower `similarity_threshold`.